The `BetaJSONSchemaOutputFormat()` function belongs to the beta API of the Claude Go SDK. Its job concerns structured outputs, which make Claude's response follow a JSON schema sent with the request. When that schema is written as a Go map, passing it through `BetaJSONSchemaOutputFormat()` has the SDK transform it. The condition to remember is the beta API, since that is where this function is used.